The Usage page, under Organization settings › Usage, holds the spending controls for Claude Tag, which is Claude working in a team's Slack channels. An Owner is the one who changes it. The page covers three things: the organization spend limit, the per-channel limits, and the per-channel spend breakdown.